**Closing the "Choose what Claude does on these repositories" dialog early**

The **Choose what Claude does on these repositories** dialog appears near the end of setup for Claude Code's Code Review, and its **Turn on** button enables the feature. Closing the dialog in any other way doesn't undo the earlier step: the selected GitHub repositories stay added. To turn Code Review on afterward, an Owner or Claude Ship admin uses the switch under **Review** again in Organization settings > Claude Ship on claude.ai.